Lena negotiates many supplier disputes and would like to see how her stance on liability caps has varied from one case to the next.

That requires reading several matter folders at once. In the litigation-legal plugin of Anthropic's claude-for-legal repository, the `matter-workspace` skill allows it under two conditions. The `Cross-matter context:` flag in the practice-level CLAUDE.md, the plugin's practice profile, must be `on` (it is `off` by default), and she must explicitly ask for the cross-matter reading. The skill's example of such a request is "compare our position on liability caps across the last five vendor matters".

Turning the flag on does not widen everyday work. Even when it is `on`, the default is to load only the active matter, the one currently selected, unless she asks for a cross-matter view.